**We looked at nine ways to make our Claude API feature faster but only ran five of them on the eval. Does the summary table get five rows or nine?**

Nine. A measured latency search on a Claude API workload weighs many changes against each other on an eval, and its options table has one row for every lever looked at, whether or not it was run. A lever is any change that might cut waiting time, such as caching, a different model or fast mode. The columns are:

```
Option | What it moves | Status | Result: seconds, quality, cost | Note
```

Your four unrun levers still get rows, with the status "not tried" and a reason for each.